**Q: We still run a model older than 5.5. I assume the commerce-agents reference agents send the per-request context the same way no matter which model it is?**

They don't. On a model before 5.5, the anthropics/commerce-agents reference agents do not append the per-request context as a system-role message in the conversation. They send the same context text as a second system block, placed behind the cache mark on the static system block.

The caching consequence is that the conversation is a cache read only until that context text changes. This is one of several differences for older models, and the "Earlier models" part of `docs/deployment.md` in the repository lists the others.